**Beginner question: Claude replied, and now I'm sending the next request in a message thread. Does my `messages` array begin with what Claude just said, or with what I say next?**

Begin with your side. In a message thread (beta on the Claude Messages API), the server already holds Claude's last reply, and you must never resend a message that the thread has. A continue request therefore usually opens with a `user` message: either the next thing the person typed, or the `tool_result` blocks that answer the `tool_use` in the previous response.

Stateless code would put Claude's previous response first, and in a continue request that returns an error. Do still save Claude's replies in your own copy of the conversation, since you need them if you have to rebuild the thread.